**Covering a calendar month without gaps or overlap**

To report all of September 2026, end the range at the first instant of October, `2026-10-01T00:00:00Z`, and begin it at `2026-09-01T00:00:00Z`. The October query can then start at the value where September's ended with no double counting. This works because Claude Platform's beta Usage and Cost Analytics API includes the `starting_at` instant and excludes the `ending_at` instant. Write each value in RFC 3339 format with a UTC offset, such as the trailing `Z` in these examples.